**Does a stakeholder summary read differently when we're the seller versus the buyer?**

Yes. The stakeholder-summary skill in the commercial-legal plugin of Anthropic's claude-for-legal repository carries through whichever playbook the underlying review memo was run against, sales-side or purchasing-side, and matches the voice to it. A purchasing-side summary tells the business owner "here's what we're getting and what we agreed to give up." A sales-side summary tells them "here's what we're selling and what we're on the hook for." The side should be noted at the top of the review memo, so Claude is told to check there first. If the memo doesn't make it obvious, the instruction is to ask the lawyer before summarizing.